Every time a new model comes out, Darius, a quality engineer at a tutoring startup, ends up judging it by trying a few prompts by hand. He would like a repeatable way to test models on his company's real work that still serves him at the next release.

Anthropic's Applied AI team demonstrates this in the on-demand webinar "Building with the Claude 5.5 Family." The team shows how to build an eval suite, a set of tests, from one's own tasks. That suite is then used in three ways: to choose the right model, to hill-climb on quality (improving results step by step against the tests), and to reuse as new Claude models ship. For Darius, that means a suite built to compare Claude Opus 5.5 with Claude Sonnet 5.5 can be run again on later models. Ben Lehrburger of Applied AI is a featured speaker.